A backend programmer wrote a lookup that finds federal Medicare datasets by title. He points it at the Medicaid data site to get drug figures, and the response does not parse.

The two sites use different catalogs, as REFERENCE-DATA.md explains in the fraud-detection skill of Anthropic's `anthropics/healthcare` repository. data.cms.gov uses a DCAT catalog, resolved from `https://data.cms.gov/data.json`. data.medicaid.gov uses a DKAN catalog instead:

```
https://data.medicaid.gov/api/1/…
```

The resolve-by-title pattern is the same on both, so his approach of finding a dataset by its title still applies. The JSON shape differs, which is why his parsing broke.

He should also not expect these datasets from the bulk fetch. The skill gets Medicaid pharmacy and utilization data from data.medicaid.gov on demand, per detector, rather than through the bulk `SOURCES` list in `scripts/fetch-reference.js`.